**`--add-dir`, `/add-dir` and `additionalDirectories` with network paths**

`--add-dir`, `/add-dir` and `additionalDirectories` are the flag, slash command and setting for adding directories in Claude Code. Version 2.1.257 (September 1, 2026) changed all three to refuse network paths, meaning UNC shares and `/net/<host>` automounts. The refusal came with a message and happened before Claude Code touched the path. On Windows, the alternative given was a mapped drive letter.